The trailing `.` in `ant apply --yes .` names the project directory, and a CI job should always include it. `ant apply` is the `ant` CLI command that creates and updates Claude API resources from files, recording what it manages in a lockfile called `claude-lock.json`. Given the directory, the run picks up resource files added since the last apply. Without it, `ant apply --yes` limits itself to files already listed in the lockfile and passes over any new one. Run the command on the default branch once a change has merged.

```bash
ant apply --yes .
```